When a mature company is valued against comparable companies, several multiples are available for each peer, including EV/Revenue, EV/EBITDA and P/E. One has to serve as the primary multiple, and enterprise value to EBITDA (EV/EBITDA) is the typical pick for such a company. That guidance comes from the Task 3 valuation reference of the initiating-coverage skill, which Anthropic publishes in the equity-research plugin of its anthropics/financial-services repository and which Claude follows when running the skill.